**Q: Which tools does the Motley AI plugin expose to Claude? I'd like the exact names.**

The Motley AI plugin in the Claude marketplace provides 13 tools. Their names, in alphabetical order, are:

```
create_model
delete
edit_model
get_identity
inspect
list_resources
query
report_feedback
resolve_feedback
save_memory
search
show_feedback
show_session
```

These tools belong to a plugin that gives Claude a governed semantic layer over a connected business database, meaning shared metric definitions, dimensions and table relationships. Some conditions from Motley's listing apply to the plugin as a whole: a Motley account is required, editing semantic definitions requires the editor role, and Motley does not change the data in an organization's databases.